**Did Claude Sonnet 5.6 stop streaming? With summarized thinking there's a quiet stretch, and then the summary shows up.**

Streaming still works, but the timing of the thinking summary changed. With `display: "summarized"`, Claude Sonnet 5.5 streams each summary while the reasoning is under way. Claude Sonnet 5.6 returns each summary after the reasoning ends, which produces the quiet stretch you noticed. The rest of the response streams as before.

The API returns no error for this, so the fix belongs in your client. Update it to show progress during the wait and to avoid timeouts. For the progress part, one option is thinking titles, a beta feature requested with `display: "titles"`, which streams short titles in place of the summary.